**How nested tables, symbols and glyphs are read aloud in Claude Code**

For people who use a screen reader with Anthropic's terminal coding tool, a nested table is read as a series of `Header: value.` lines. A transcript symbol comes through as a short label, and glyphs that are only decorative are hidden from the output. The release that brought this improved screen-reader handling was Claude Code 2.1.200.